Phase applies to drugs and biologics, so a protocol summary following the NIH/FDA template offers N/A alongside 2 and 3 as values. For enrolling sites, the author gives a general count only and notes whether the study is meant to include sites outside the United States. For participants, six items are specified: geographic location, general health status, demographic group, age, gender and sample size. These are the Phase, sites and Study Population fields of the Synopsis in the template shipped with Anthropic's clinical-trial-protocol skill.